**Identifying which agent requests a token**

An authorization server has to know which agent in a self-hosted Claude Managed Agents deployment is asking for an access token, and whether the operator listed that agent. A claim shared among agents can't answer this, and `sub` is unreliable since its value can change. In a workload authorization grant, which is the deployment's signed JWT, the identifier to compare against the operator's list is the combination of `iss` and `agent_id`.